A fleet-tracking company's tech lead must pick one thinking level for a Claude Opus 5.5 coding agent and is leaning toward `xhigh` "to be safe."

The effort parameter governs thinking, tool calling, and self-verification. Anthropic measured Claude Opus 5.5 on its SWE-bench Pro subset, a test-checked coding benchmark. Costs are per task, not per solved task:

| Effort | Tasks solved | Cost per task |
| --- | --- | --- |
| `low` | 87.4% | $0.11 USD |
| `medium` (default) | 92.8% | $0.21 USD |
| `high` | 95.3% | $0.29 USD |
| `xhigh` | 96.7% (a single run) | $0.74 USD |

From `low` to `high`, score climbs steeply with spend. The step to `xhigh` adds 1.4 points for more than double the cost. The lead should sweep two or three levels on real tickets, each in a separate session.